**Filling the gap left by a dropped connection**

While a client is disconnected from a Claude Managed Agents session, the agent can go on emitting events, and a fresh stream won't replay them because streams carry new events only. The Python remedy has an order: connect with `client.beta.sessions.events.stream(session.id)`, and once the stream is open, fetch the past.

```python
history = [e for e in client.beta.sessions.events.list(session.id) if e.processed_at]
```

That list overlaps with what the client handled earlier and possibly with the live stream. A `seen` set of `event.id` values makes the overlap harmless, since each ID is handled once no matter which route delivered it.